# Version checklist for Claude Code Notification hooks

Before sharing a `Notification` hook configuration, compare each machine's Claude Code version with the types that the configuration matches.

**v2.1.233: `permission_prompt` in hosted sessions.** Claude Desktop and the VS Code extension host Claude Code by sending permission requests to the Agent SDK's `canUseTool` callback. Earlier versions didn't fire `permission_prompt` there. It now runs about six seconds after Claude asks for permission, whether or not you are typing, unless you or a `PermissionRequest` hook answer first. To disable it in these sessions, set `CLAUDE_CODE_DISABLE_PERMISSION_PROMPT_NOTIFY_HOOKS` to `1`.

**v2.1.234: three types for claude.ai usage limits.**

* `quota_auto_resume_fired` reports that a paused task is continuing. This happens at the reset, or sooner when an action in Claude Code during the wait restores usage, such as switching models, upgrading your plan, or adding usage credits, subject to a model-setting exception.
* `quota_auto_resume_stale` reports a reset that passed during a computer sleep longer than about 30 minutes. The task stays paused until you press `Enter`.
* `quota_auto_resume_disabled` reports that Claude Code stopped waiting and did not continue. The causes are a continuation blocked before it reached the model, a continued task that kept hitting the limit, or, during a wait Claude Code started on its own, `autoContinueAtUsageLimit` being turned off or the reset moving more than 24 hours away. Picking **Don't continue automatically** or pressing `Esc` or `Ctrl+C` doesn't trigger it.

**v2.1.288: `auth_storage_failure`.** Completed authentication normally fires `auth_success`. When a claude.ai sign-in from a terminal session completes but Claude Code can't save the new credentials to its credential storage, `auth_storage_failure` fires in its place.